An advisor has a meeting with a retired couple tomorrow and a dozen places where their accounts don't line up with their estate documents. She has time to raise perhaps three of them and needs to know which ones come first.

The estate-and-tax-brief skill in Anthropic's Claude for Financial Advisors plugin addresses this by sorting every estate-plan mismatch into one of three priority tiers: High, Medium or Low. A mismatch here is a gap between what the plan intends and what an account actually shows in its titling or beneficiary. The tiers are ranked so that the highest-consequence items appear first. The skill calls this prioritized list of flags "the point of the brief". She can start it with a request such as "does [client]'s estate plan match their accounts" and read the Flags part of the brief from the top down.